# Timeline: Wiz's Library Migrations to Go with Claude Code

This sequence follows Anthropic's customer story on Wiz, a cloud security company whose codebase is in Go. The story gives no calendar dates and names no Claude model version.

**Two years on the backlog.** Liron Levin, an engineer on Wiz's Data Security Posture Management team, wanted to end inconsistent PDF parsing results. A manual port of the Python library pypdf would have needed two to three months, which he said no product manager would prioritize.

**A Saturday, first hour.** Levin tried the migration with Claude Code, whose contextual understanding had set it apart in his evaluation; he called its problem-solving abilities "on another level compared to other tools." Within one hour of prompting, basic functionality worked against hundreds of test PDFs.

**About ten hours in.** After iterative development, the Go library handled all 500 of Levin's pathological test cases.

**About twenty hours in.** Ten hours of active development and ten of testing had turned pypdf, with more than 50,000 lines and over 20 years of development, into 18,413 lines of Go.

**Release behind a feature flag.** In production, 99% of results matched the original library. The other 1% had to be debugged against real customer data that had to remain on-premises.

**In production.** The library reached production within days and fully replaced the sandboxed Python solution. It processes PDFs at least 2x faster than the Python implementation.

**A second port.** Levin then converted fastText, a 20,000-line C++ data classification library, to Go in two days. Claude Code wrote Go assembly code along the way, and the 5,434 lines of verified Go passed 100% of model validation tests.